**Node.js requirement of MCP TypeScript SDK v2**

MCP TypeScript SDK v2, the Model Context Protocol package `@modelcontextprotocol/server`, requires Node.js 20+. The v1 package, `@modelcontextprotocol/sdk`, required Node.js 18+. In Anthropic's mcp-builder skill, the template package.json of the SDK v2 guide sets an engine floor of 20.3 and declares the package type as `module`. The relevant fields are:

```json
{
  "type": "module",
  "engines": { "node": ">=20.3" }
}
```